Features that haven't yet joined the standard Claude API still need a way in, and beta headers supply it: they unlock experimental functionality and new model capabilities early. One such feature lets Claude curate an agent's memory from earlier session transcripts inside Claude Managed Agents. It is named dreams, it is in research preview, and its list of required beta headers has two entries, `dreaming-2026-04-21` and `managed-agents-2026-04-01`.